A backend developer wrote an alert that fires whenever a skill row arrives without a readable name, assuming something broke. It now fires daily.

A null `skill_display_name` in Get Skill Usage (`GET /v1/organizations/analytics/skills`, for Claude Enterprise organizations with a `read:analytics` key) is a documented outcome. Besides most rows for members' own skills, the field is null in four situations:

1. The skill comes from an Anthropic-provided plugin, whose names are not resolved.
2. The organization skill or plugin's name can no longer be found, for example because it has since been deleted.
3. `skill_name` is already a display name.
4. Display-name resolution is not enabled for the organization.

In the third case the readable text is already sitting in `skill_name`. The developer should drop the alert and show `skill_name` whenever the display field is empty.